A director asks Lucía, an engineering operations manager at a shipping firm, two questions: is spending on automated pull request reviews rising, and which repositories are expensive to review? She doesn't want to wait for the bill to answer.

Code Review for Claude Code, available on Team and Enterprise plans without zero data retention enabled, offers two places to monitor spend. The weekly cost chart in the Code Review analytics dashboard, at https://claude.ai/analytics/code-review, shows weekly spend and answers the question about the trend. The per-repo average cost column in admin settings answers the other: the repositories table in the **Code Review** section lists each repo's average cost per review, based on recent activity.

Lucía reads the chart for the direction of spending and compares the column across repositories to find the costly ones.